Claude Platform on AWS is available in every AWS commercial region. Signing up provisions a new Anthropic organization, and an organization you already have with Anthropic can't be converted into one for this platform. Amazon Bedrock works differently: neither `bedrock-mantle` nor `bedrock-runtime` requires an Anthropic organization at all.